**Does the chargeback need more than project tags?**

Ask first whether the department or client being charged does any work outside claude.ai projects. Counting project tags alone calls for the Usage and Cost Analytics API's report by project tag. If standalone chats or Claude Code and Cowork sessions must be charged back too, the feature to use is chat and session tags, whose reports are in beta for eligible Claude Enterprise organizations.